Dynamic workflows in Claude Managed Agents (beta) let a coordinator agent start a workflow run for work with many pieces. They are on by default with the `multiagent_20261001` type and recommended for every team, unless the user has ruled them out or asked to keep the agent's cost down. The coordinator's `system` prompt should name the tasks that start a run, such as reviewing hundreds of documents, cross-checking many sources, or repeating one step across many items. In the Python SDK:

```python
system="For a change across many files, start a workflow run that reviews them in parallel.",
multiagent={"type": "multiagent_20261001", "workflows": {"type": "enabled"}},
```